**`keepsBeneath()` on the `$.ui.mount` handle**

`keepsBeneath()` is a method on the handle that `$.ui.mount` returns in a Claude Code mod test, and it requires Claude Code v2.1.321 or later. In a test with no `ui.render` stub, it resolves to `true` when the drawing includes what `next(e)` returned, and to `false` when the mod's hook left that out. A stub is a function registered with `on` that answers in Claude Code's place. If the test registers one for `ui.render`, use `find` to look for what the stub drew.

```typescript
// ui is the handle from $.ui.mount
expect(await ui.keepsBeneath()).toBe(true)
```